**Comparison: how HubSpot, Salesforce and Zoho CRM model a lead**

The field mapping in crm-of-record.md, a shared file in Anthropic's Small Business plugin, tells skills where each CRM keeps lead data. The three systems model leads differently, and the file says this difference matters more than the field names.

| Need | HubSpot | Salesforce | Zoho CRM |
|---|---|---|---|
| Lead pool | Contacts with `lifecyclestage` = `Lead`/`MQL` | `Lead` object, `IsConverted = false` | the separate `Leads` module |
| Status | `hs_lead_status` | `Status` | `Lead_Status` |
| Statuses to exclude | `Unqualified` | the org's unqualified values | `Not Qualified` / `Junk Lead` |
| Source | `hs_analytics_source` | `LeadSource` | `Lead_Source` |
| Created | `createdate` | `CreatedDate` | `Created_Time` |
| Last touch | `notes_last_contacted` | `LastActivityDate` | `Last_Activity_Time` |

HubSpot treats a lead as a stage on a contact, while Zoho gives leads a module of their own. Salesforce needs the `IsConverted = false` filter because a converted lead's row persists and has to be excluded. Monday.com is absent from the table because it has no lead object; the crm-autopilot skill covers its board-as-CRM shape.

Company is the structural difference that the file singles out. A Zoho lead holds its company name in a plain `Company` field. Salesforce has the same plain `Company` field on the lead and uses `AccountId` → `Account.Name` on a contact. HubSpot requires a second hop to the contact's associated company record, and a missing association makes the company-fit dimension silently score flat. For that reason company fit is more reliable where Zoho is the CRM of record.

Two last-touch fields can be empty. Salesforce's `LastActivityDate` is set by completed Tasks and Events and stays null on a record that nothing was ever logged against. Zoho's `Last_Activity_Time` is populated on Deals but frequently null on Leads.